What happens when a request to Claude Sonnet 5 or later, or to Claude Opus 5 or later, contains only `model`, `max_tokens` and `messages`? The Claude API applies a thinking mode anyway, even though the `thinking` parameter is absent. That mode is adaptive thinking, the one otherwise requested with `thinking: {type: "adaptive"}`. This default on omission is stated for Opus 5+ and Sonnet 5+; for Opus 4.6+ and Sonnet 4.6+ in general, the setting to send is the explicit adaptive one.